**Q: We use the advisor tool and are upgrading to Claude Fable 5.2. Which models can fill the advisor role?**

Only two. Anthropic states that if you use the advisor tool with Claude Fable 5.2, the advisor has to be Claude Fable 5.2 or Claude Mythos 5.2. A setup that names another model as the advisor, such as Claude Opus 5.5 or Claude Fable 5.1, doesn't meet that requirement. Claude Mythos 5.2 is the same model as Claude Fable 5.2, and it is for organizations in Anthropic's Cyber and Life Sciences Verification Programs.